**Listing and running NetSuite reports and saved searches from Claude**

For NetSuite reports and NetSuite saved searches, the Claude marketplace's NetSuite listing offers two tools apiece. Reports are covered by a list tool, `ns_listAllReports`, and a run tool, `ns_runReport`. Saved searches get the matching pair, `ns_listSavedSearches` and `ns_runSavedSearch`. All four names appear among the 17 tools shown at claude.com/marketplace/plugins/oracle-netsuite.